# Case study: which tools work when Claude Science runs directly on a Windows PC?

A researcher's Windows PC has **Run directly on this PC** turned on, so Claude Science runs code on Windows itself and not in the default virtual machine. The Claude desktop app is version 19.39161. She sorts her tools before starting.

**Supported.** Her Python scripts and their pip packages can run. So can her R scripts, because she installed R on the PC herself, and an analysis program in the Program Files folder. Her organization has a package mirror, so at this app version the pip packages come from it. Installs would fail if the mirror needed a login. On a version before 19.39161, they would come from public PyPI.

**Uncertain.** A Git script and a Node.js script may not work. The same goes for a program that needs a license server and another installed in her user folder.

**Not working yet.** One pipeline depends on Conda packages, and another step calls for Claude Science's built-in R. Neither works yet when code runs directly on Windows.

For those last two, the fix depends on the PC. If it can run the virtual machine, she turns **Run directly on this PC** off. If it can't, she connects another machine, such as the lab's Linux server. The recommended way to connect a server, lab machine or cluster is remote control: she runs one command on the server, it connects over HTTPS, and code runs in a sandbox that limits which files and sites it can reach.